**Staring at a decoded Google token payload full of fields. Which ones matter before I attempt the exchange with Anthropic?**

Check three claims before running the Workload Identity Federation exchange at `POST /v1/oauth/token`:

- `iss`, the issuer, must be `https://accounts.google.com`.
- `aud`, the audience, must be `https://api.anthropic.com`.
- `email` must equal the service account address in your Anthropic federation rule.

A token for an example account would include:

```json
{
  "iss": "https://accounts.google.com",
  "aud": "https://api.anthropic.com",
  "email": "inference-worker@my-project.iam.gserviceaccount.com"
}
```

If `email` is absent, request the token from the Google Cloud metadata server with `format=full`. Once all three check out, run the exchange; success returns an `access_token` starting with `sk-ant-oat01-`.